Zero image edits is the cost of the most common kind of multi-segment video in QuickDesign's skill: a UGC promo where the model simply speaks from one segment to the next. Because nothing major changes in props or pose between segments, the original source reference image can serve the entire video and no extra image is generated. The skill's narrative-arc reference puts this as the first question of its per-segment decision tree and labels it the pure talking-head case.